One shared settings file feeds every container at a crossword-publishing startup, from the dashboard to the machine where the puzzle agent runs shell commands. The file includes `ANTHROPIC_API_KEY` so the dashboard can read backlog numbers. With Claude Managed Agents (beta) on self-hosted workers, that layout has a flaw: setting `ANTHROPIC_API_KEY` on the worker host exposes an organization-scoped credential to the agent's tool calls.

The fix is to split the file and remove that variable from the worker host. The two operations endpoints, `GET /v1/environments/{environment_id}/work/stats` for queue statistics and `POST /v1/environments/{environment_id}/work/{work_id}/stop` for ending a session, accept either the organization API key or the environment key. The recommended pattern is still to call them from monitoring or operations tooling on a different host, authenticated with the organization API key. The dashboard keeps the key, and the worker container never sees it.